**Sending unparseable tool input back to Claude**

Returning bad input from a fine-grained streamed tool call takes three steps in the Claude Messages API. Put the raw text under the `INVALID_JSON` key of a JSON object, serialize that object into a string, and flag the reply as an error. Because of the serialization, the inner quotes appear escaped below. The string goes in `content` of a `tool_result` block, and the flag is `is_error` with the value `true`.

```json
{"type": "tool_result", "tool_use_id": "toolu_01A09q90qw90lq917835lq9", "is_error": true, "content": "{\"INVALID_JSON\": \"<the unparseable input you received>\"}"}
```